Swapping one model name for another looked like a one-line change to the developer of a spreadsheet-formula helper. His requests never stated how hard the model should work, so he assumed that moving from Claude Opus 4.6 to Claude Opus 5.6 left that setting untouched.

It did not. The effort parameter steers adaptive thinking, the mode in which the model decides how much to think, and its default on the Claude API varies by model:

| Model | Default effort |
| :-- | :-- |
| Claude Opus 4.6 | `high` |
| Claude Fable 5.2 | `high` |
| Claude Opus 5.6 | `medium` |
| Claude Sonnet 5.6 | `medium` |
| Claude Haiku 5.5 | `medium` |

A request that omits effort ran at `high` on Claude Opus 4.6 and runs at `medium` on Claude Opus 5.6. To keep the level the same across the switch, he should set effort explicitly.